**Q: I heard the multi-agent-swarm plugin can be switched off just by flipping one field in its settings file. True?**

True. The plugin-settings skill in the plugin-dev plugin (anthropics/claude-plugins-official) cites multi-agent-swarm as a real-world example of a Claude Code plugin using a settings file, `.claude/multi-agent-swarm.local.md`. The skill describes the plugin's `agent-stop-notification.sh` hook this way: it checks whether the file exists and exits quickly if not. It then parses the YAML frontmatter, the fields between the `---` lines, to get `coordinator_session`, `agent_name` and `enabled`. It sends notifications to the coordinator if `enabled` is on. This allows quick activation or deactivation through `enabled: true/false`. The skill's sample file has `agent_name: auth-implementation`, `coordinator_session: team-leader` and `enabled: true`.